A developer whose company manages Claude Code from the Enterprise Admin Console may be asked how to log in and find no entry for the organization. **Claude account with subscription** is the fallback in that case, while **Your organization** is preferred whenever it appears. Both paths continue in the browser, where the developer chooses the organization once more. The screen that offers these options is **Select login method**.